# Handover notes: where each value comes from in our Claude Managed Agents service (Java)

These notes are for the engineer taking over a Java service built on Claude Managed Agents, which the Anthropic Java SDK exposes as a beta under `client.beta()`. They explain where to look when a value is needed.

**The GitHub MCP address is in the agent setup code.** The agent uses an MCP (Model Context Protocol) server reached by URL, and this object is passed to `.addMcpServer(...)` when the agent is created:

```java
BetaManagedAgentsUrlMcpServerParams.builder()
    .name("github")
    .url("https://api.githubcopilot.com/mcp/")
    .build()
```

A search for a token near these lines finds nothing, because the object holds no auth.

**The GitHub credential is in a vault.** A vault stores credentials for MCP server URLs. Our session code calls `.addVaultId(vault.id())` on the `SessionCreateParams` builder to attach it. We attach one today, although a session can take more.

**The webhook secret is in the process environment.** We build the client with `AnthropicOkHttpClient.fromEnv()`, which reads the secret from `ANTHROPIC_WEBHOOK_SIGNING_KEY`. For that reason the webhook handler fills `UnwrapWebhookParams` with the body and the headers only. A new deployment target needs that variable set.

**Environment details come from the API.** Two lookups are available:

```java
var environments = client.beta().environments().list();
var env = client.beta().environments().retrieve(environment.id());
```

The first lists the environments and is the place to start when the ID is unknown. The second fetches one environment once its ID is in hand.